Priyanka runs developer tooling at a logistics company on Claude Enterprise. Whenever the team agreed on a new baseline for Claude Code, she posted a JSON snippet in the engineering channel and hoped people would copy it. She wanted a single call that a script could make to set the default.

The Claude API has an endpoint for this, named Update RBAC Group Default Claude Code Managed Settings. Its route is `POST /v1/organizations/claude_code/managed_settings/rbac_group_default`. One call sets the default Claude Code managed settings, replaces them if a document is already stored, or clears them when the `settings` value is `null`.

The endpoint belongs to the Claude Code Managed Settings API, which is in beta and open to Claude Enterprise organizations only. Priyanka's script needs an organization-level Admin API key carrying the `write:claude_code_managed_settings` scope, plus the header `anthropic-beta: ce-claude-code-managed-settings-2026-10-06` on every request.